Investigating a production issue, reviewing a deployment and checking for vulnerabilities are three tasks a Claude Code user can carry out on real data from their own Dynatrace environment, brought straight into the session. The tool that links Claude Code to that environment for these tasks is the Dynatrace plugin, which appears in the Claude marketplace on claude.com.